**Our Claude cost report shows `"amount": "123.78912"` with `"currency": "USD"`. So we spent about $124 on that line, right? And why five decimal places?**

You spent about $1.24. In responses from the legacy Get Cost Report endpoint, `GET /v1/organizations/cost_report`, the `amount` field is expressed in the lowest currency unit, which for USD is cents. Divide by 100 to get dollars: `"123.78912"` cents comes to roughly $1.24, and `"123.45"` represents $1.23.

The extra digits are fractional cents, which the field can include. It also arrives as a decimal string rather than a JSON number, so parse it before doing arithmetic. The `currency` value is currently always `"USD"`. New integrations should use `GET /v1/organizations/analytics/cost` in the Usage and Cost Analytics API rather than this endpoint.